In Anthropic's small-business plugin, the social-content-engine skill directs Claude to present all Canva designs in one grouped response and to follow them with a single prompt asking which design the owner wants to keep. The skill's reason is that a grouped batch triggers Cowork's side-by-side carousel, which renders correctly, whereas separate image blocks for each design turn into broken gray "Show Image" placeholders. Its sample prompt reads:

```
Here are 4 hero designs for Week 1. Scroll through the carousel
above and let me know which one to keep.
```